Before deleting anything, an operator at a museum's audio-guide company wants proof. Helm has failed since a database restore although the servers are ready, and she suspects an environment's key is newer than the backup.

Self-hosted Claude Managed Agents on Kubernetes runs a Job that checks each environment's key against the database, and its log gives the answer. Open a second terminal and set `$server` to the name of the server's Deployment:

```bash
server=$(kubectl -n cma-server get deployment -l anthropic.com/role=server -o jsonpath='{.items[*].metadata.name}')
```

Rerun the server's `helm upgrade` in the first terminal. While it waits, read the log in the second:

```bash
kubectl -n cma-server logs job/$server-environment-<environment-name>
```

The environment name is listed under `environments` in the server values file. A line reading `Secret {namespace}/{name} records key {key}` confirms the mismatch, and a different error points to another problem that you fix instead.